A failed attempt to add a User to an RBAC Group through the Claude API can end in one of the general HTTP errors or in an error specific to the Add RBAC Group Member endpoint, such as `sandbox_egress_restricted`. Error-handling code in a Claude Enterprise organization, the only kind with access to the RBAC Groups API, should allow for both. The specific code is found in the response body, as the value of `error.details.error_code`.